**`/reload-plugins` after an auto-update in Claude Code**

`/reload-plugins` is the in-session Claude Code command that loads new plugin versions into a session that is already running. Plugin auto-update, the background pass that refreshes marketplaces with auto-update on, changes the plugin files on disk. Run the command to start using those versions now:

```
/reload-plugins
```

If you don't run it, the new versions load by the next time you start Claude Code.